Before adding a "describe this poster" button to a print shop's ordering site, the developer has two questions: does the reply need special parsing, and what token usage might one call show?

A Messages API request containing an image returns an ordinary assistant message with a `text` block. In Anthropic's vision example on `claude-opus-5-6`, one image and the question "What is in the above image?" produced these fields, with the description shortened here:

```json
{
  "type": "message",
  "role": "assistant",
  "content": [{"type": "text", "text": "This image is a beautiful minimalist/flat-design illustration..."}],
  "model": "claude-opus-5-6",
  "stop_reason": "end_turn",
  "usage": {"input_tokens": 1030, "output_tokens": 350}
}
```

The counts of 1030 input tokens and 350 output tokens belong to that one image and answer, so the shop should read `usage` on its own posters. The code that handles text-only replies works here too: find the block whose `type` is `text` and display it.